**What a read-back can't tell you about MCP `configs`**

A read-back of an agent shows the entries in an MCP toolset's `configs` (C#, Go: `Configs`), whether or not their names match a tool. In Claude Managed Agents on Amazon Bedrock (beta), an entry with an unmatched name raises no error and still appears in the response. The tool that it was meant for follows the toolset's `default_config` (Java, PHP: `defaultConfig`; C#, Go: `DefaultConfig`) instead. To know that an entry applies, compare its name with the AgentCore Gateway's tool list and use the exact name found there.